**Choosing how new Claude Code sessions approve tool calls**

Someone who wants new Claude Code sessions to default to a different approval behavior does it in a settings file, with the key `defaultMode`. What that key changes is the default permission mode, the setting that governs how Claude Code approves tool calls. Claude Code offers six such modes, and their names are `bypassPermissions`, `dontAsk`, `auto`, `plan`, `acceptEdits`, and `default`.